**Sessions**, an entry in the sidebar of the console on a self-hosted Claude Managed Agents server, leads to your agent sessions. Select it, then select the session you want. The session's page updates as the agent works, and you can send the agent a message from there. The console, which requires single sign-on, can also be used to create agents and start sessions.